**Gateway model discovery and `modelPicker` in Claude Code**

Gateway model discovery is a Claude Code feature for sessions routed through an LLM gateway, the proxy an organization runs between Claude Code and the model provider. Enabling it fixes a `/model` picker that lacks gateway models because their names aren't in Claude Code's built-in list. It covers model IDs containing `claude` or `anthropic`; names can also be added with the model configuration variables. The `modelPicker` setting is a separate cause: a lineup that replaces the built-in options must have the gateway models added to it. When managed settings supply that lineup, ask your administrator to add them.